`feed_messages`, called inside `each_message` on the Ruby SDK's tool runner (beta) for the Claude API, performs a take-over: your code sends the yielded assistant message and a `tool_result` for every call, and the tool function does not run.

```ruby
# inside each_message
runner.feed_messages(
  { role: "assistant", content: message.content },
  { role: "user", content: tool_results }
)
```

One side effect needs attention. `max_iterations`, the setting that bounds the runner's loop, ignores turns handled this way. Keep your own count of them and stop at a limit you choose.